**What if a model we need gets no provider review in Auto mode?**

*We tested Auto mode checks for Claude Desktop on 3P, and one model that our people depend on isn't getting its actions reviewed by the provider. If nothing changes by the deadline, what should I do?*

Turn off **Allow Auto mode**, which is the `autoModeEnabled` key. That is the step to take if the provider still doesn't review actions for a needed model when Claude Code's built-in safety check ends on February 16, 2027, at 10 AM Pacific Time (18:00 UTC).

The built-in check covers actions the provider doesn't review. After it ends, an action that needs a review and gets none waits for user approval or doesn't run. Auto mode leaves the Claude and Code tabs after each user quits and reopens the app.